**Replacing text that occurs several times with Claude Code**

When the text to change shows up in more than one place in a file, Claude Code's Edit tool needs either more context or an instruction to change them all. Claude can lengthen the search text until it pins down one occurrence, or pass `replace_all: true`. The comparison is literal, so a lone whitespace or indentation character that differs from the file makes it fail. These requirements are the uniqueness and match checks on the tool's `old_string` input.